Once in a long while, the newsletter signup job of a PHP cooking blog dies with an error about reading a property on something that is not an object. The line at fault reads `$email` straight from the result of `$message->parsedOutput()`.

That method belongs to structured outputs in the Claude PHP SDK, where a `StructuredOutputModel` class sets the schema for Claude's response. It returns the typed model instance on success. If parsing fails, it returns `null` or an error array. A null check alone would miss the array, so narrow the type with `instanceof` before touching any field.

```php
use Anthropic\Lib\Concerns\StructuredOutputModelTrait;
use Anthropic\Lib\Contracts\StructuredOutputModel;

class ContactInfo implements StructuredOutputModel
{
    use StructuredOutputModelTrait;

    public string $name;
    public string $email;
}

$client = new Client();

$message = $client->messages->create(
    maxTokens: 1024,
    messages: [['role' => 'user', 'content' => 'Sign up Tom Berg, tom@example.com.']],
    model: 'claude-opus-5-6',
    outputConfig: ['format' => ContactInfo::class],
);

$contact = $message->parsedOutput();
if ($contact instanceof ContactInfo) {
    echo $contact->email;
}
```